**Q: My understanding is that signing a BAA with Anthropic clears an organization that handles PHI to use Enterprise Frontier Safeguards. Correct?**

That's mistaken. On Claude Platform, accepting the terms grants access to Enterprise Frontier Safeguards (EFS, in beta) only to organizations that do not process protected health information (PHI). Holding a Business Associate Agreement (BAA) with Anthropic leaves that restriction in place. Claude Platform on AWS and Claude Models on Google Cloud (Anthropic managed) have the same PHI limit.

Switching clouds doesn't get around it for a BAA holder either. With a BAA, EFS isn't currently available on Amazon Bedrock or on Claude Models on Google Cloud (Google managed).